**Worked example: pricing a cost-reduction loop for a Claude app**

A team wants to lower the cost of a Claude-powered app by hill-climbing, which means changing the app and rerunning a fixed eval round by round. The app runs Claude through Bedrock and the eval is graded by a judge model. The figures below are illustrative.

With no earlier results file, the engineer runs a small sample and sums the `usage` fields for all cases, judge calls included. She looks up Bedrock's per-token prices, since first-party Claude API rates do not automatically apply there, and prices cached reads at their much lower rate for the model in use. Suppose one pass at one rep works out to $4.

The plan is 5 rounds at 2 reps. Counting the baseline, the formula `(N + 1) × R × $X` gives (5 + 1) × 2 × $4 = $48. She adds a small allowance for per-round analysis and the team approves a ceiling just above that sum.

Her first candidate is a prompt instruction of 300 tokens in an app that makes 10 requests per case. It adds 300 × 10 = 3,000 input tokens per case. If those tokens cost more than the instruction is predicted to save, the candidate is rejected before a round is spent on it.

Later she wants 3 reps. The total would become (5 + 1) × 3 × $4 = $72, above the ceiling. She raises this with the team before proceeding and does not shrink the case set unannounced to compensate.